An agent's work can be split so that tools execute in a place the customer sets up while Anthropic's infrastructure keeps running the agent loop, meaning orchestration, context management and error recovery. For the tool side, a team chooses between its own infrastructure and a managed provider such as Cloudflare, Daytona, Modal or Vercel. Claude Managed Agents offers this arrangement as self-hosted sandboxes, which Anthropic announced in public beta.